**Three signals that a template is negotiable**

How does Claude know that it may depart from a report layout? An Agent Skill on Claude Platform can say so in three places. The opening line calls the layout a sensible default and tells Claude to use its best judgment. The placeholders are loose: "[Overview]", "[Adapt sections based on what you discover]" and "[Tailor to the specific context]". A closing line permits adjusting sections for the analysis type. Used when output benefits from adaptation, this is the flexible form of the template pattern.